`make_nws_request` is the HTTP helper in the example Rust Model Context Protocol (MCP) weather server. It sends a `reqwest` GET to the National Weather Service (NWS) API with a User-Agent header and `Accept: application/geo+json`, calls `error_for_status()`, and deserializes the JSON into `T`. The `get_alerts` tool uppercases the state code and passes the helper the URL `{NWS_API_BASE}/alerts/active/area/{state}`, where `NWS_API_BASE` is `https://api.weather.gov`.

```rust
const USER_AGENT: &str = "weather-app/1.0";

async fn make_nws_request<T: DeserializeOwned>(url: &str) -> Result<T> {
    let client = reqwest::Client::new();
    let rsp = client
        .get(url)
        .header(reqwest::header::USER_AGENT, USER_AGENT)
        .header(reqwest::header::ACCEPT, "application/geo+json")
        .send()
        .await?
        .error_for_status()?;
    Ok(rsp.json::<T>().await?)
}
```